**Continue or create? Choosing the next request on a message thread**

Before each call, an application using message threads (beta on the Claude API) chooses between two `thread` values. `{"type": "continue", "previous_message_id": "<previous id>"}` extends the stored conversation, and `{"type": "create"}` uploads the full conversation and starts over.

**Continue in these situations:**

- The user or a tool has something new to add. Use the thread's latest response `id`, because each `id` can be continued only once.
- You want a different `max_tokens`, `stop_sequences`, `stream`, `metadata` or `service_tier`. These are free fields and can differ on every turn.
- The last response stopped with `stop_reason: "pause_turn"`. Continue from its `id` with `"messages": []`, and hold back any new `user` message, which the API rejects during the pause. Requests that enable Resumable Messages (beta) use other steps after a `max_tokens`, `server_timeout`, or `pause_turn` stop.

**Create a new thread in these situations:**

- The user edits an earlier message, or you want to branch from one. Threads are append-only.
- You need another value for a fixed field such as `model`, `tool_choice` or `thinking`. Send the full conversation with the new values.
- You need another `system` or `tools`, the two create-only fields.
- Resuming a paused turn returned a 404 error. Replay everything, including the paused response.

A change to `system` or `tools` has one more consequence on a model with preserved thinking. The `thinking` and `redacted_thinking` blocks already in the conversation become invalid, and sending them can produce a "bound to a different conversation" 400 error. Strip them from the create request and from every later replay, and expect the model to answer without that earlier reasoning.